A fourth-grade teacher types one line on a Sunday evening: she needs something on fractions for Tuesday. She has no patience for a long interview about class size, timing and materials before anything useful appears.

Anthropic's `k12-lesson-plan-creation` skill, published in the `anthropics/k12-teacher-skills` GitHub repository, caps that interview. In Step 1, called Clarify, it tells Claude to read the subject reference file first. For her request that is the math file, `references/math.md`. The reading comes first because the file's clarify section defines both the priorities and the defaults for the subject.

Claude is then to ask at most 2 clarifying questions, picked according to that file's priority ranking. Everything else is filled in from the file's defaults, and the skill says to apply those silently, without walking the teacher through each one.